An associate at a boutique advisory firm has built a tidy comparison grid in Excel, with helper columns and formulas beside it, and wants it on a client slide without dragging the workings along. The pitch-deck skill in the Pitch Agent plugin, part of Anthropic's anthropics/financial-services GitHub repository, has a formatting standards reference with four rules for this move into PowerPoint.

First, paste the formatted table only, leaving out any source data or calculations. Second, resize it to fill the designated area, because the table should occupy its full section. Third, verify column widths and adjust them so that no text is truncated. Fourth, check whether the formatting was preserved, since colors, borders and fonts may need adjustment after the paste. For the associate, the helper columns stay in the workbook and only the finished grid reaches the slide.